A logistics company's chief technology officer receives a vendor proposal to move a twenty-year-old billing system onto new servers unchanged. It looks fast, and she wonders whether it counts as fixing the system. Anthropic's guide "The Code Modernization Playbook" has a name for this kind of move: a "lift-and-shift" migration. The guide says such migrations promise quick wins but really just relocate problems, and at "a not insubstantial cost."

Scrapping everything is not the guide's answer either. It calls throwing away decades of refined business logic wasteful and risky. It defines code modernization as thoughtfully transforming how that logic lives in an organization's infrastructure. In practice this means asking how the architecture can evolve, what tools would help the team work better, and which practices are holding it back.